A handler that skips its pause logic now and then may be branching on `response.stop_reason == "compaction"` in Python and nothing else. That condition is false whenever safeguards block the summary, since the Claude Messages API then returns `refusal`, although it has still paused. For requests using the beta threshold compaction edit `compact_20260112` with `pause_after_compaction` enabled, the reliable test is whether `response.content` contains a `compaction` block, the block that holds the summary when one is written.